`QuickStart.java` is the file that holds the Java code of the Claude API quickstart. It is saved in the project's Java source directory, which is usually `src/main/java/`. Building and running it requires a JDK of version 25 or later, plus one build tool on the `PATH`, either Gradle or Maven. This command creates the project directory with the source directory inside it:

```bash
mkdir -p claude-quickstart/src/main/java && cd claude-quickstart
```